An agency builds Claude-based chat widgets for restaurants and gives each project its own workspace in the Claude Console. One more workspace is a sandbox where interns run experiments, and its noise would clutter the monitoring dashboards. The lead wants traces from everything but the sandbox, including projects that already exist in a dozen workspaces.

Two settings on an OpenTelemetry destination shape what gets delivered. **Workspaces** picks whose spans the destination receives, with three options: **All**, **Selected**, or **All except**. Here **All except**, with the sandbox excluded, fits; **Selected** would mean picking each wanted workspace instead.

**Span content**, in the **Traces** section, is either **Metadata only** or **Full content**. Choosing **Full content** also makes an optional **Maximum content size in MB** setting available under **Advanced**. Adding or changing these settings takes the admin role.